Custom tools and memory stores are the two requirements that decide how a self-hosted Claude Managed Agents environment gets its worker, the process that polls for work and executes tool calls. The command-line option, `ant beta:worker poll`, cannot serve either one, since its tools cannot be changed and attached stores are never mounted. A team whose agent calls an in-house ticketing tool, or keeps notes across sessions in a memory store, runs the SDK's `EnvironmentWorker`, which is also the primary path for self-hosted workers in general.